# Four mistaken beliefs about Managed Agents session data

Each belief below is easy to form when reading a session in Claude Managed Agents, which is in beta on the Claude API and Claude Platform on AWS.

**"`web_fetch_requests` is 0, so the agent never fetched a page."** The `server_tool_use` counts inside a session's `usage` exist for pricing. Because web fetch requests have no per-request charge, they are not metered, and the counter reads `0` either way. Its neighbor `web_search_requests` does count, since web searches are priced into the session's list cost per request.

**"The two `active_seconds` values should match."** They answer different questions. Suppose two threads each run for the same 60 seconds. The value in `usage` counts overlapping activity once and gives 60, while the value in `stats` sums each thread's own active time and gives 120. The session's runtime cost is priced on the `usage` figure.

**"Every message has a Deltas view."** In the Claude Console session viewer, open to Developers and Admins, the Inspector panel's Events tab lists raw events in server order and shows the JSON of any you select. The additional Deltas view of a message's event deltas appears for messages that streamed while the page was open. The tab also covers the current thread, not every thread at once.

**"The transcript disappears when the work ends."** Sessions are stateful resources, and a transcript stays until you delete it. Managed Agents is not eligible for zero data retention (ZDR), apart from self-hosted Managed Agents under Legacy ZDR.